# Questions and answers: Mastodon Posts Skills - Automations.app

**Who makes this plugin, and how many skills does it hold?**
The maker is Automations.app. The plugin appears in the Claude marketplace, where its listing describes 12 practical Mastodon Agent Skills for organic fediverse posting. The answers below rest on that listing.

**Can it help with answering people in a Mastodon conversation?**
Yes. The `mastodon-community-reply-drafts` skill takes a conversation provided by the user and prepares reply drafts that are respectful and useful. The drafts preserve context and protect participant privacy.

**Will those replies promote the brand?**
Avoiding unsolicited promotion is part of the reply skill's stated design.

**How does the plugin approach hashtags?**
With a short list. The `mastodon-hashtag-discovery-plan` skill picks a small, audience-relevant hashtag set and plans ethical organic discovery around the post.

**Does the hashtag skill scrape accounts or create trends?**
No. Scraping accounts and manufacturing trends are both excluded, and so is overclaiming how far a post reaches in the fediverse.

**Which skill checks a post against a particular server?**
That is `mastodon-instance-norms-review`. For an organic brand post and a selected Mastodon server, it reviews the fit on three counts: local rules, culture and moderation expectations.

**When does that server review take place?**
It takes place before any human publication, so the post is assessed against the server's norms ahead of a person posting it.